# From MCP types to Claude API types: the conversion layer in Python

A Model Context Protocol (MCP) server can expose tools, prompts and resources, each in MCP's own format. When you run the MCP client yourself, those values have to be translated before the Claude API accepts them. The Anthropic Python SDK provides four translators in the module `anthropic.lib.tools.mcp`, installed with `pip install "anthropic[mcp]"` on Python 3.10 or later.

Each translator has a destination. The output of `async_mcp_tool` goes to `client.beta.messages.tool_runner()`. The outputs of `mcp_message` and `mcp_resource_to_content` go to `client.beta.messages.create()`. The output of `mcp_resource_to_file` goes to `client.files.upload()`.

In the lines below, `client` is an `AsyncAnthropic()` instance and `mcp_client` is an initialized MCP session. A prompt arrives as a list of messages, so the helper is applied to each entry:

```python
prompt = await mcp_client.get_prompt(name="my-prompt")
response = await client.beta.messages.create(
    model="claude-opus-5-6",
    max_tokens=1024,
    messages=[mcp_message(message) for message in prompt.messages],
)
```

A resource, read with `await mcp_client.read_resource(uri=...)`, has two possible forms. As a content block it sits in a user message beside an instruction such as "Summarize this document". As a file object it is uploaded, and the result carries the file's `id`:

```python
file_resource = await mcp_client.read_resource(uri="file:///path/to/data.json")
uploaded = await client.files.upload(file=mcp_resource_to_file(file_resource))
print(uploaded.id)
```

Translation is not always possible. An unsupported content type, an unsupported MIME type or a resource link makes the helper fail with `UnsupportedMCPValueError`. The Java and C# SDKs name this failure `AnthropicInvalidDataException`. The Go SDK calls it `UnsupportedValueError` and returns it as an error instead of throwing it. The resource-link case is avoidable: resolve the link with your MCP client first, then convert what it points to.